An attestation made on the Security posture page in claude.ai has its structured fields and any saved written comment stored for the usual length of time under three data-handling settings. One is zero data retention (ZDR) for Claude Code, where Anthropic stores both parts of the attestation despite the setting's name. The other two settings that leave the retention period unshortened are customer-managed encryption keys (CMEK) and a HIPAA-ready Enterprise plan.